**Documents as message content in the Claude API C# SDK**

A user message sent to Claude can hold more than a string. When its `Content` is a `List<ContentBlockParam>`, the message is a sequence of blocks, and one of those blocks can be a document. Anthropic's C# SDK represents it with `DocumentBlockParam`.

The block's `Source` property says where the document comes from. Its type, `DocumentBlockParamSource`, is a union, meaning that it holds exactly one of several alternative types. There are five:

1. `Base64PdfSource`
2. `UrlPdfSource`
3. `PlainTextSource`
4. `ContentBlockSource`
5. `FileDocumentSource`

The first variant suits a PDF whose bytes the application has already encoded as base64. It asks for one value from the caller, `Data`, which is the encoded string. The other two fields are preset by the class: `Type` becomes `"base64"` and `MediaType` becomes `"application/pdf"`.

A question about the PDF travels in the same message as the PDF. The document block and a `TextBlockParam` with the instruction share one list:

```csharp
var message = new UserMessageParam {
    Content = new List<ContentBlockParam> {
        new DocumentBlockParam { Source = new Base64PdfSource { Data = base64String } },
        new TextBlockParam { Text = "Summarize this PDF" },
    },
};
```

Two levels of choice appear in this snippet. The list's element type, `ContentBlockParam`, admits both the document block and the text block. Inside the document block, `Source` admits any of the five source variants. All of these are non-beta types, and the message goes into the `Messages` property of a request sent with `client.Messages.Create`.